"Set up manually" is the form-based way to create a scheduled task in Claude Cowork. Click "Scheduled" in the left sidebar, then "New task" in the upper right, then "Set up manually." In the **Create scheduled task** modal, enter the task name, the prompt describing what the task does, the approval mode, and the frequency: hourly, daily, weekly, on weekdays, or manually. A model and a working folder are optional, though picking a folder means the task runs only while your computer is awake and Claude Desktop is open. Click "Save" to add the task.